After a service account's workspace role is changed successfully in the Claude API, the HTTP 200 body describes the membership. In the example response it holds `service_account_id`, `workspace_id` and `workspace_role`, along with `created_by_actor_id`, a boolean named `implicit`, and `type` set to `"service_account_workspace_member"`. The endpoint producing this body is Update Service Account Workspace Member in the beta organization API, and the returned object is called `BetaServiceAccountWorkspaceMember`.